**`failed` results: text only, never empty**

`status: "failed"` ends a Claude API tool call with an error, and it limits what the `tool_result` block may hold. The `content` must be text, and it can't be empty. This is the rule that governs `is_error: true`, which has the same meaning as `failed`.

```json
{
  "type": "tool_result",
  "tool_use_id": "toolu_01",
  "content": "Job 12 stopped: the test runner crashed.",
  "status": "failed"
}
```

A block that uses `status` leaves out `is_error`, since the two fields can't appear together.